A travel-booking backend in Java has a front end that expects each itinerary as grouped sections, one object for the flight and another for the hotel. The developer has been regrouping flat fields by hand after every Claude response.

Structured outputs in the Claude Java SDK can produce the grouping directly. The SDK derives a JSON schema from a Java class, and composition, meaning a class that holds other classes as fields, leads to nested JSON. In minimal form:

```java
static class A { public String a; }
static class B { public String b; }

static class Composed {
    public A composedA;
    public B composedB;
}
```

A schema derived from `Composed` gives output of this shape:

```json
{
  "composedA": { "a": "hello" },
  "composedB": { "b": "world" }
}
```

Each field name becomes the key of its own inner object. An `Itinerary` class with `public Flight flight` and `public Hotel hotel` fields would nest the same way.